`evaluated_permission` is a field on all three tool call events in a Claude Managed Agents (beta) stream: `agent.tool_use`, `agent.mcp_tool_use` and `agent.custom_tool_use`. On a custom tool call it decides whether the client runs the tool. The custom event also identifies the tool in `event.name` and supplies its arguments in `event.input`, which a TypeScript handler can log:

```typescript
case "agent.custom_tool_use":
  console.log(`\nCustom tool call: ${event.name}`);
  console.log(`Input: ${JSON.stringify(event.input)}`);
  // evaluated_permission decides whether you run it
  break;
```